Higher limits for starting memory-curation jobs on the Claude API come through support, reachable at https://support.claude.com. Without such an increase, creating these jobs stays under the default rate limits, a condition that holds during the research preview. The jobs in question have Claude review an agent's past session transcripts to clean up its memory store, and Claude Managed Agents calls them dreams.